**How an Agent SDK conversation can be picked up later**

To continue an earlier conversation, a Python agent built on the Claude Agent SDK uses `resume=`. This works because the SDK saves each conversation to disk, including the prompts, the tool calls the agent made and the results that came back. When the agent is hosted, those transcripts must be persisted so that a restart does not lose them. The name for one such saved conversation is a session.